**A bulk retitling script that stops halfway**

Yuki, an operations engineer, feeds a CSV of conversation IDs and new names into a cleanup script. It crashes on row 14, where the name cell holds only spaces, and again on a row whose ID was cut short when pasted.

Both crashes are expected behavior of `rename_session()` in the Python Agent SDK. The function raises `ValueError` if `session_id` is not a valid UUID or if `title` is empty, and a title must be non-empty after stripping whitespace. It raises a different exception, `FileNotFoundError`, if the session cannot be found. Catching the two separately lets Yuki tell bad input from a missing session and continue with the remaining rows.

```python
from claude_agent_sdk import rename_session


def safe_rename(session_id, title):
    try:
        rename_session(session_id, title)
    except ValueError:
        print("Invalid UUID or empty title:", session_id)
    except FileNotFoundError:
        print("Session not found:", session_id)
```